Testing a voice assistant requires spoken input, and the Claude Cookbook's ElevenLabs voice assistant notebook simulates it by having ElevenLabs synthesize a short greeting to Claude. The Python code collects the resulting audio chunk by chunk in an `io.BytesIO()` buffer, ready for the transcription step. The model is `eleven_v3`, the format is `mp3_44100_128`, `VOICE_ID` names the selected voice, and the ElevenLabs client method doing the work is `text_to_speech.convert`:

```python
audio_data = io.BytesIO()
for chunk in elevenlabs_client.text_to_speech.convert(
    voice_id=VOICE_ID,
    output_format="mp3_44100_128",
    model_id="eleven_v3",
    text="Hello, Claude. ",
):
    audio_data.write(chunk)
```